Consider a Claude Enterprise MCP tunnel that is already running with a setup token, whose operators now want to issue the server certificate themselves. They get there with a second install, which replaces the original one. Replacing the first install with a second is the procedure for changing the certificate option on any running tunnel install.